Setting `citations.enabled=true` on a single document is not enough when a Claude API request carries several. The citations feature, which attaches supporting passages to Claude's claims, is configured document by document, and a request can't combine documents that have it enabled with documents that don't. When you build the content list in Python, give every document block the same entry:

```python
"citations": {"enabled": True},
```

Leaving it off one document while the others have it produces the unsupported mix.